After a client meeting, a wedding planner has a page of scribbled notes: call the florist Thursday, send the couple a revised quote, have her assistant confirm the venue. She wants these turned into proper GoHighLevel entries without typing each one into a form.

The add-tasks skill in Task Manager for GoHighLevel, a Claude marketplace plugin, handles this. It adds one or several GoHighLevel tasks from plain words, meeting notes or a message. Each task gets a customer, date, time and owner. Nothing is added until she approves. The skill's description names the phrases it is meant for, including "remind me" and "add a task or to-do", so she can paste her notes and ask for the tasks.